"What should I have ready before I sit down with Claude?" asks a marketing operations lead. His team's custom data analysis skill has no coverage of campaign data, and he wants to collect answers from colleagues ahead of time.

He can prepare for three questions. The data-context-extractor skill, in the data plugin of Anthropic's anthropics/knowledge-work-plugins repository, improves an existing skill through Iteration Mode. During its Targeted Discovery step, the skill has Claude ask these domain-specific questions:

- "What tables are used for [domain] analysis?"
- "What are the key metrics for [domain]?"
- "Any special filters or gotchas for [domain] data?"

Here `[domain]` stands for the area that needs more context, which in his case is marketing. In the same step, Claude explores the relevant tables with the warehouse's schema tools and then creates a new reference file for the domain.